**Q: I have an existing helper shaped like `function ($request, $next, $prefix = 'app')`. Since the third argument has a default, I can register it as middleware in the Anthropic PHP SDK as is, right?**

No, the default value won't protect it. The SDK supplies a third argument to every middleware on every call: the request's `Anthropic\RequestOptions`, which merges client and per-call options. Your `$prefix` would receive that object instead of `'app'`.

Rewrite the callable before registering it so that the third position is either absent or declared as `?RequestOptions $options = null`. Pass the prefix some other way, for example as a property of a class that implements `Anthropic\Middleware`.